The `definition` field of a `tool_definition` object takes a complete `tools` entry: name, description and `input_schema`. Under the Claude API beta `inline-tools-2026-09-15`, that object is the `tool` of a `tool_addition` block, sent in one `role: "system"` message appended to the conversation. The request's `tools` array stays identical to the first request's. The same shape adds a new tool or redefines one that has the same name.

```json
{
  "role": "system",
  "content": [
    {
      "type": "tool_addition",
      "tool": {
        "type": "tool_definition",
        "definition": {
          "name": "check_stock",
          "description": "Return the units in stock for a product code.",
          "input_schema": {
            "type": "object",
            "properties": {"code": {"type": "string"}}
          }
        }
      }
    }
  ]
}
```